`input_transformations` is the response field that lists thinking blocks dropped for an account mismatch, each with `reason: "organization_binding_mismatch"`. The listing requires the `thinking-binding-controls-2026-08-01` beta header and is available on the Claude API and Claude Models on Google Cloud (Google managed). The drops occur because thinking blocks from Claude Fable 5.2 and Claude Mythos 5.2 work only in the producing account or a linked one. Sent from any other account, a block is removed before the model receives it, and the request succeeds.